Before the first release of a continuity tracker for comic-book writers, the developer asks whether the prompt needs housekeeping rules for the saved character and plot files. The tracker gives `claude-opus-5-6` the Claude API's memory tool (`{"type": "memory_20250818", "name": "memory"}`), which keeps files under `/memories` between conversations.

The rules can be left out at first. The tool description that Claude receives already says to keep the memory directory organized, so repeating it is unnecessary. Reinforcement is for the case where clutter shows up anyway, such as stale files about abandoned storylines. Then this note can go in the prompt:

```text
Note: when editing your memory folder, always try to keep its content up-to-date, coherent and organized. You can rename or delete files that are no longer relevant. Do not create new files unless necessary.
```

Because the tool is client-side, the tracker's handler has to implement `rename` and `delete` for that tidying to happen.